A user profile on Claude Platform stands for one end customer, and each end customer gets exactly one. When the end customer is a company, the profile represents the company as a whole, so its individual people don't get profiles of their own. Send the company profile's `uprof_` ID on every Claude API request you make for anyone who works there.